`ant messages create` is the `ant` CLI command for sending a message request to Claude, and it can request JSON outputs, meaning a response that follows a schema. The command takes a YAML body, which a `<<'YAML'` heredoc can supply. That body contains `model`, `max_tokens`, `messages`, and an `output_config` whose `format` has `type: json_schema` and a `schema`.

```bash
ant messages create <<'YAML'
model: claude-opus-5-6
max_tokens: 1024
messages:
  - role: user
    content: "Extract the name and email: John Smith (john@example.com)"
output_config:
  format:
    type: json_schema
    schema:
      type: object
      properties:
        name: {type: string}
        email: {type: string}
      required: [name, email]
      additionalProperties: false
YAML
```